**Q: I thought each turn in the Claude Agent SDK started with a clean slate. Why does my long session keep using more context?**

Because the context window, meaning the total information available to Claude during a session, does not reset between turns. A turn is one pass through the agent loop, and across those passes everything accumulates: the system prompt, tool definitions, conversation history, tool inputs and tool outputs.

Tool outputs can be a large share of that. Reading a big file or running a command with verbose output can use thousands of tokens in a single turn. A long session with many tool calls therefore builds up far more context than a short one.